**Before and after: moving a Go Messages call to the beta surface for compaction**

An ordinary Claude API call in the Anthropic Go SDK uses `client.Messages.New` with `MessageNewParams`:

```go
response, err := client.Messages.New(ctx, anthropic.MessageNewParams{
    Model:     "claude-opus-5-6",
    MaxTokens: 16000,
    Messages:  []anthropic.MessageParam{ /* ... */ },
})
```

Compaction and context editing are in beta, so adopting either one means switching to the beta counterparts. The method becomes `client.Beta.Messages.New`, the parameter struct becomes `BetaMessageNewParams`, which has the `ContextManagement` field, and the history becomes a `[]anthropic.BetaMessageParam`. Rewritten for compaction on Claude Opus 5.6, the call reads:

```go
params := anthropic.BetaMessageNewParams{
    Model:     "claude-opus-5-6",
    MaxTokens: 16000,
    Betas:     []anthropic.AnthropicBeta{"compact-2026-01-12"},
    ContextManagement: anthropic.BetaContextManagementConfigParam{
        Edits: []anthropic.BetaContextManagementConfigEditUnionParam{
            {OfCompact20260112: &anthropic.BetaCompact20260112EditParam{}},
        },
    },
    Messages: []anthropic.BetaMessageParam{ /* ... */ },
}

resp, err := client.Beta.Messages.New(ctx, params)
```

`Model` and `MaxTokens` carry over unchanged. Two fields are new: `Betas` lists `compact-2026-01-12`, and `ContextManagement` holds the `Edits` slice.

Every element of `Edits` has the union type `BetaContextManagementConfigEditUnionParam`. A union selects its variant through an `Of...` field that is set to a pointer, which explains the `&` before the empty `BetaCompact20260112EditParam{}`. Setting `OfClearToolUses20250919` would select the edit that clears old tool results, and that edit needs the `context-management-2025-06-27` beta in place of `compact-2026-01-12`.

One caution comes with compaction: the summary in a returned compaction block can hold secrets, so it should not be displayed or written to logs.